**Archiving a deployment with a gcloud access token**

To archive a deployment (a configured agent instance in the Claude Managed Agents beta) from a Google Cloud project, put the project name, the `global` location and the workspace ID in the URL, and authenticate with an access token printed by `gcloud`:

```bash
curl https://claude.googleapis.com/v1/projects/$ANTHROPIC_GOOGLE_CLOUD_PROJECT/locations/global/workspaces/$ANTHROPIC_GOOGLE_CLOUD_WORKSPACE_ID/invoke/v1/deployments/$DEPLOYMENT_ID/archive \
    -X POST \
    -H 'Content-Length: 0' \
    -H 'anthropic-version: 2026-10-21' \
    -H 'anthropic-beta: managed-agents-2026-04-01' \
    -H "Authorization: Bearer $(gcloud auth application-default print-access-token)"
```

This request is how Archive Deployment is invoked on Google Cloud (Anthropic managed).